Every entry in a Message Batch needs a label and a set of request parameters. In the Anthropic Python SDK, the label is an identifier stored under `custom_id`, and the parameters, identical to those of the standard Messages API (`model`, `max_tokens`, `messages` and so on), are nested under `params`. The entries form the `requests` list passed to `client.messages.batches.create()`.

```python
from anthropic import Anthropic

client = Anthropic()

client.messages.batches.create(
    requests=[
        {
            "custom_id": "my-first-request",
            "params": {
                "model": "claude-opus-5-6",
                "max_tokens": 1024,
                "messages": [{"role": "user", "content": "Hello, world"}],
            },
        },
        {
            "custom_id": "my-second-request",
            "params": {
                "model": "claude-opus-5-6",
                "max_tokens": 1024,
                "messages": [{"role": "user", "content": "Hi again, friend"}],
            },
        },
    ]
)
```